A Claude support conversation started in the support messenger includes only the person who started it. Other people are added through email. Replies from Anthropic's team are emailed to the address on that person's Claude account, and replying from this email thread with a colleague in cc brings the colleague in. Their replies then join the same conversation. The affected user and an IT admin are typical people to add.